**Seeing the application's side of a Managed Agents session**

API tracing shows what happened on the server, but a developer may also want the application's view of a Claude Managed Agents session: each request as it was sent, and each custom tool as it ran. Those OpenTelemetry spans originate in the Anthropic SDK, so they require SDK tracing. With both kinds of tracing set up, a request such as `anthropic.sessions.events.send` has a CLIENT span that parents a same-named SERVER span from the API, and custom tool runs show up as `anthropic.custom_tool_use`.